A data analyst is asked to vouch for a report that was produced at night with nobody looking. He needs a way to check the numbers without rebuilding them.

The morning-plant-pulse skill in Anthropic's Claude for Manufacturing plugin delivers the structured dataset behind the page, including a figures block. The skill says the block matters most in this chain because nobody is watching the run. Every count on the page, and every count in any list of data problems, is printed from a computation and listed with its filter, and the page quotes the block. Every trend point is in the block too, with the records it came from. The skill also names the defect to look for: a problem count that does not equal the problems listed under it. The analyst can start by comparing those two.